**Q: About to deploy workers for a self-hosted sandbox on Claude Platform on AWS. Is there a ready-made policy, and can I reuse it for our developers' roles to keep things simple?**

There is a managed policy, `AnthropicSelfHostedEnvironmentAccess`, but keep it on the workers. It includes `aws-external-anthropic:ProcessEnvironmentWork`, the AWS IAM action that a self-hosted sandbox worker needs to handle environment work items: polling for them, acknowledging them, sending heartbeats, stopping them and posting results. That action should go only to principals that run self-hosted environment workers. A developer role that runs no worker shouldn't receive `ProcessEnvironmentWork`, whether directly or through this managed policy.